"Command not found," reports the data-cleaning agent at a market research firm, on a script that ran fine last week. The only change was moving execution from Anthropic's containers to a bare server in the firm's office.

The cause is a difference between the two environment options in Claude Managed Agents (beta). In a cloud environment, each session gets a fresh Linux container with common languages, databases, and utilities already installed. A self-hosted sandbox doesn't include those preinstalled runtimes and packages. It has only whatever the worker provides, the worker being the program the firm runs to carry out the agent's bash and file tool calls.

The fix is on the firm's side: make the worker provide every runtime and package the scripts need. Returning to a cloud environment brings back the preinstalled set, plus any extra packages the firm chooses to install.